Deciding who may open the bucket is part of planning for the Enterprise Frontier Safeguards beta. There are two reasons. Anthropic writes copies of prompts and responses there in a form that your team can read, and those copies might include requests for which no Safety Case ever follows. An access plan that assumes every copy corresponds to a Safety Case can therefore underestimate what the bucket holds. The readable copies are called Transcripts.